**Q: We're adding an MCP server to an agent. Does my approval code need to change?**

Our Claude Managed Agents TypeScript loop only has a case for `agent.custom_tool_use`, with approvals working well there. Surely that covers every tool?

**A:** It covers custom tools only. Built-in tools arrive as `agent.tool_use` events and MCP tools as `agent.mcp_tool_use` events. Either can pause for your decision when `evaluated_permission` is `"ask"`, so the loop needs a branch that sends a `user.tool_confirmation`:

```typescript
if (
  (event.type === "agent.tool_use" || event.type === "agent.mcp_tool_use") &&
  event.evaluated_permission === "ask"
) {
  await client.beta.sessions.events.send(session.id, {
    events: [
      {
        type: "user.tool_confirmation",
        tool_use_id: event.id,
        result: (await approve(event)) ? "allow" : "deny",
      },
    ],
  });
}
```

You write `approve()`: ask a person or apply your own rule. Deny when the run is unattended, and never allow every paused call.